# Self-test: timing and silence in `external_key` events

These exercises cover the customer-managed encryption key (CMEK) events in organization webhooks, a beta feature of the Claude API. KMS means your key management service.

**1. A key is disabled at 14:00. Its workspaces each get about one Messages API request a minute. When should `external_key.failed` appear?**
Usually by 14:30, and requests might still be succeeding then. Lower traffic stretches the delay.

**2. The key works again at 16:00 under the same traffic. What about `external_key.recovered`?**
Expect it at about 16:30.

**3. An event shows `"created_at": "2026-11-20T09:14:07.482913Z"`. Did the key fail at 09:14:07?**
That value doesn't say. It records when Anthropic first tried to send the event, here with fractional seconds.

**4. Which field names the affected workspace?**
None does. `data` holds `type`, `id` (starting `ekey_`) and `organization_id`; several workspaces can share one key.

**5. Why might a disabled key with no traffic produce no event?**
A refusal is visible to Anthropic only when a request uses the key.

**6. A key is fixed, then sits unused for two days. What might be lost?**
`external_key.recovered`, because Anthropic stops waiting for a success about a day after the last refusal.

**7. The KMS times out for an afternoon. Which events can you count on?**
Neither, as an outage isn't a refusal. Both events, and Anthropic's emails, might also be missed when keys at several organizations start failing at about the same time.

**8. When can one failed key silence a whole endpoint?**
When it is the default workspace's key and it encrypts the endpoint's name, description or signing secret. Every event might be missed until the key works, its own `external_key.failed` included.